# Rewriting a Thin Pull Request Description After a Hill-Climb

An engineer used `/claude-api hillclimb` to improve a Claude-powered research assistant against a fixed eval. The scenario is illustrative. The first draft of the PR description read:

```text
Changes: reworded the system prompt.
Score improved.
```

A reviewer cannot decide to merge from this. Here is a stronger version of the same parts:

```text
Applied changes
- [TUNE] System prompt now asks for the answer before the supporting
  detail, because train failures showed answers buried at the end.

Before/after transcripts (baseline vs winner): cases 4, 17, 31

What I'd try next
- effort=medium looked promising on latency; prompt not re-tuned for it
- summarize tool description is still vague
- judge could move to claude-sonnet-5-6
```

**The reason is specific.** Each change now in the codebase brings its one-sentence "why" from `change.md`, the note recorded for that round. "Reworded the system prompt" says what was touched but not how it helps, and the report's job is to make the diff trustworthy enough to merge.

**The tag signals choice.** `[TUNE]` tells the owner that this was a judgment call that lifted the score and can reasonably be declined. With all applied changes labelled `[TUNE]` or `[REQUIRED]` (a fix for something broken), the diff can be accepted piece by piece.

**The evidence is visible.** Two or three pairs put the baseline and winning transcripts for one prompt next to each other. The cases are picked to show the targeted behavior, so a reader can judge quality directly.

**The open levers are named.** They are volunteered, concrete, and would include anything that needed a bigger change than the target allowed. Had the score stayed flat, saying so alongside these ideas would beat inflating a marginal gain.